**SDK thread helper and dropped streams**

The SDK thread helper for Claude API message threads (beta) holds on to partial output when a stream ends midway through a response. It keeps the blocks that finished and whatever text arrived. On the next turn it sends the full conversation in a new create request. There is no automatic retry. To resend the interrupted turn instead, call `send()` with no messages; the method is `Send()` in Go and C# and `send_message()` in Ruby.

In Python, with `thread` as the helper:

```python
thread.send()
```